**I can't find a tool-running method on `client.Messages`**

*Autocomplete on `client.Messages.` shows me streaming, but I expected something there that streams and also executes my tools. Am I looking in the wrong spot? Claude API, Go.*

Look under `client.Beta.Messages`. Streaming with tools is a beta feature in the Go SDK, handled by the streaming tool runner that `NewToolRunnerStreaming` creates:

```go
runner := client.Beta.Messages.NewToolRunnerStreaming(tools, anthropic.BetaToolRunnerParams{BetaMessageNewParams: params, MaxIterations: 5})
```

The runner takes two jobs off your application. It builds each message from the stream, and it runs that message's tool calls. In the line above, `tools` is a `[]anthropic.BetaTool` and `params` is a `BetaMessageNewParams`. Events are read through `runner.AllStreaming(ctx)`. The runner doesn't validate tool input against the tool's schema, so your handler should check it.